**Timeline: Anthropic's cybersecurity work with Claude, January to July 2026**

Five Anthropic articles from the first seven months of 2026 cover defensive partnerships, tests of attack capability and the discovery of weaknesses in software and algorithms.

**January 8, 2026.** In "Experimenting with AI to Defend Critical Infrastructure", Anthropic described a partnership with Pacific Northwest National Laboratory. The two organizations explored how AI can help defenders find and fix vulnerabilities before attackers do.

**January 16, 2026.** "AI models on realistic cyber ranges" reported on the Claude models that were current at that date. According to Anthropic, they could succeed at multistage attacks on networks with dozens of hosts, and they did so using only standard, open-source tools.

**March 6, 2026.** Anthropic published "Reverse engineering Claude's CVE-2026-2796 exploit". CVE-2026-2796 is the identifier of one of the vulnerabilities that Claude found in Firefox, and the post examined in depth how Claude wrote an exploit for it.

**June 2, 2026.** "Expanding Project Glasswing" announced that Anthropic was extending the project to approximately 150 new organizations in more than fifteen countries. Project Glasswing is an Anthropic effort in which Claude has been used to find vulnerabilities.

**July 28, 2026.** The subject moved to cryptography. In "Discovering cryptographic weaknesses with Claude", Anthropic reported that its researchers had found weaknesses in cryptographic algorithms, and the model they used was Claude Mythos Preview.